**I use Claude Code on the web and assumed Anthropic's own sites were exempt from my environment's domain list. Does a Bash request to their docs site follow my allowed domains or not?**

It follows them. Claude Code 2.1.239 (August 21, 2026) changed Claude Code on the web so that requests from Bash and other tools to non-API anthropic.com hosts, such as the www and docs hosts, go through the session's network proxy. Because they pass through that proxy, the allowed domains of your environment apply to them. If a tool call needs to reach one of those hosts, check it against your environment's allowed domains. The change covered the non-API hosts on anthropic.com.